**Q: Full physical at every visit under the clinical-trial-protocol skill?**

No. Anthropic's clinical-trial-protocol skill, from the life-sciences repository, uses two kinds of examination in protocol Section 8.2. A complete physical examination, covering all body systems, takes place at the baseline visit and the final visit. Interim visits get a directed physical examination, which focuses on findings related to the intervention. The listed exam components are general appearance, vital signs, HEENT (head, eyes, ears, nose and throat), cardiovascular, pulmonary, abdominal, neurological, musculoskeletal and skin. Disease-specific exams, such as tumor measurements or a neurological exam, are also covered.